A workplace tools manager, Ingrid, wonders which staff chat privately with Claude inside Slack and how many tokens those conversations use, apart from everything else they do with Claude.

Claude Tag is Claude in Slack, and its usage carries a spend category. The `claude_tag_categories[]` filter of the Claude API's per-user token report restricts results to the categories `dm`, `engaged`, `monitoring`, `proactive` or `scheduled`. For direct messages:

```http
GET /v1/organizations/analytics/user_usage_report?starting_at=2026-06-01T00:00:00Z&claude_tag_categories[]=dm
```

Usage with no category never matches. Adding `group_by[]=claude_tag_category` breaks values out per category. Because this report covers only usage attributed to a user account, Claude Tag usage in Slack channels is left out, and one-to-one direct messages count only for members who have connected a Claude account. The legacy endpoint requires a Claude Enterprise plan and an API key with the `read:analytics` scope.